The agentic workflow, as Anthropic's guide "How to prepare for AI-driven code modernization projects" uses the term, is a custom Claude Code dynamic workflow. It distributes the modernization across many smaller parallel subagent workstreams, and those workstreams produce the changes. The workflow is built around three things decided earlier: the target (the tech stack and behavior the modernized code must have), the certificate (the conditions for a change to be considered correct) and the promotion policy (the path certified changes take into production). Building and refining it is step five of six.